**I saved my contacts as CSV from a European copy of Excel. I figure I have to convert the semicolons to commas before importing to TRES?**

That isn't necessary. European Excel exports use `;` as the delimiter instead of `,`, and the tres-import-contacts skill in the TRES Finance plugin for Claude Code allows for it: comma parsing is tried first, and if the expected headers aren't found, it retries with a semicolon. A second Excel quirk is handled too. According to the skill, Excel-saved CSVs include a UTF-8 BOM, the byte-order mark `\ufeff`, which corrupts the first column header so that it may read `\ufeffContact Name`. The skill always opens CSVs with `encoding='utf-8-sig'` to deal with this.